**Q: I heard prefill is gone from Claude. Does that mean I can't send assistant messages at all anymore, on any model?**

No, the change is narrower than that. Prefill means giving Claude a partial assistant message to continue from, and support ended only for a prefill on the last assistant turn, only on Claude 4.6 and later models and Claude Mythos Preview. Two things are untouched. Models earlier than Claude 4.6 still accept prefills. Assistant messages placed elsewhere in the conversation, such as earlier turns of a chat history, remain allowed on the newer models too.

As for what you lose: intelligence and instruction following have improved enough in these newer models that most jobs once done with prefill no longer need it.